**Can the beta header go once the other model has finished the turn?**

*I figured the Resumable Messages header only mattered for the request that got refused and for the retry. The fallback worked, so I planned to send follow-up turns without it.*

Keep sending it. Resumable Messages is a beta feature of the Claude API, and after a fallback, later requests need to keep the `resumption-2026-10-08` beta header. This holds whether another model took over the refused turn through a retry with the resumption token or through server-side fallback. Those later requests also carry every complete block as received, including the `fallback` block that marks the takeover. If your code adds the header per request, make sure that it stays on for the requests that follow the fallback.